**Does Claude just pick the genome and settings on its own and launch the nf-core pipeline on my samples?**

No. The nextflow-development skill, in the bio-research plugin of Anthropic's knowledge-work-plugins repository, marks a decision point before the run on real data, and it tells Claude to confirm two things with you there. The first is which reference genome to use. The second is the set of options specific to the pipeline you chose: the aligner for rnaseq (gene expression), the tools for sarek (variant calling), or the `read_length` for atacseq (chromatin accessibility). This confirmation comes in Step 5 of the skill's workflow, just before the `nextflow run` command.